One entry on Nadia's benchmark dashboard looked like a record: an agent team answered in a fraction of the usual time. On inspection, the answer stopped mid-sentence.

The Python notebook "Multi-agent teams under latency pressure and budgets" in the Claude Cookbook guards against that misreading. Its loop treats an agent as finished when the Messages API `stop_reason` is not `tool_use` or the response has no `tool_use` blocks. If the reason was `max_tokens`, meaning the output limit cut the response off, the final text gets a label with the agent's name:

```python
if resp.stop_reason != "tool_use" or not calls:
    final = texts[-1].strip() if texts else f"[{name} ended with {resp.stop_reason}]"
    if resp.stop_reason == "max_tokens":
        final = f"[{name} hit max_tokens; answer truncated] {final}"
    break
```

Without that prefix, a truncated answer would read as a fast run. Nadia can filter her timings on the marker before comparing runs on `claude-fable-5-1`, the notebook's default model.